**Seven categories for classifying a matter (product-legal plugin)**

Vendor MSA, customer agreement, NDA, SaaS subscription, amendment, renewal, or other: these are the choices a client engagement's file lists for its category in Anthropic's claude-for-legal product-legal plugin. Whichever is picked comes with a rationale of one line. The list appears under the `## Matter type` heading of the `matter.md` template, which the matter-workspace skill uses when it writes the file for a new matter.